### Which calls need a handler for `transcript_page_read_limit_exceeded`?

**Q:** Our Compliance API client wraps chats, the Activity Feed, and both local and remote session transcripts. Should every wrapper expect the "page too large" error?

**A:** Just one of them. In Claude's Compliance API, `transcript_page_read_limit_exceeded` comes only from the local session transcript endpoint:

```text
GET /v1/compliance/apps/sessions/local/{session_id}/messages
```

Local sessions are the ones that run on users' machines; remote sessions run in the cloud. The remote counterpart, `GET /v1/compliance/apps/sessions/remote/{session_id}/messages`, does not return this code, and neither do the chat or Activity Feed endpoints. The local endpoint can return it for a page of a very large session, as a 400 `invalid_request_error` with the code in `error.details.error_code`. Put the handler in the wrapper that pages through local session messages.